A texted Claude sign-in code that never shows up, or that gets rejected, has a few standard remedies under two-step verification by text message. Make sure the phone can receive texts, and compare its number with the last two digits displayed on the sign-in screen. Read and follow whatever message appears under the code box. Then ask for another code with "Send a new code," or, where that choice is missing, click "Use a different email" or "Start again" and repeat the sign-in.